An initiation report, which begins equity research coverage of a company, is supposed to pass a final review before Claude delivers it, and every item in that review has to be confirmed complete first. The list of items is titled "Quality Control Checklist for Initiation Reports". It ships as `assets/quality-checklist.md` inside the initiating-coverage skill, which belongs to the equity-research vertical plugin in the anthropics/financial-services repository that Anthropic publishes on GitHub.